An estimator at a job shop has two quote lines open. One came with a drawing and the note *"same as our PN-4402-A housing, 10 mm longer."* The other is a new revision of a part the plant has already made. She wonders whether both can start from an existing CAD model.

The rfq-to-quote skill in Anthropic's Claude for Manufacturing plugin treats them differently. Step 7 builds an internal model of each part so the plant can estimate hours, and it sorts lines into paths. Path B, adapting a prior part's model, needs a drawing for the line plus a different part whose model on file is named as the starting point. The first line qualifies. The second does not: a new revision of a part the plant already made is C2, built from the drawing, and an earlier revision of the same part never makes a line Path B.